**A timeline: one application, two SDK major versions**

This sequence follows a C# application that calls the Claude API through the Anthropic C# SDK, the `Anthropic` NuGet package. It tracks a single value, the API version, which is the version of the Claude API that a request uses. All requests use one.

**Stage 1: the first install.** The team adds a major version of the package that predates 13. From then on, the application's requests use the API version that was current when that major version was released. The installed major number is what determines it.

**Stage 2: routine maintenance.** The team takes minor updates within the same major version. The package contents change, but the API version doesn't, because the SDK links the API version to its major number.

**Stage 3: a newer API version is released.** API version `2026-10-21` becomes available. The running application is still on its original SDK major version, so it carries on with the older API version it has used since stage 1.

**Stage 4: the migration.** The team decides to adopt `2026-10-21`. With this SDK, a new API version comes with a new major version, so the work involves upgrading the package to 13.0.0, the first release that uses `2026-10-21`. Anthropic's guide "Migrating to API version 2026-10-21" covers how to do the upgrade.

**Stage 5: after the upgrade.** Requests now use `2026-10-21`. The rule from stage 3 applies again: while the application stays on major version 13, it keeps that API version.